**Q: I'm new to the Zoom Video SDK for Linux and reading the architecture guide in the Zoom plugin. What does the last of its three steps actually cover?**

The SDK architecture guide in the video-sdk skill of the partner-built Zoom plugin (in the anthropics/knowledge-work-plugins repository) describes a three-step pattern: get a singleton or helper, implement a delegate, then "Subscribe & Use". Step 3 is divided into three sub-patterns. Pattern A controls your own streams through Helpers, such as the audio, video and share helpers. Pattern B receives data from other participants through Pipes, which you obtain from a user object and subscribe to. Pattern C injects custom data through Virtual Devices, such as a virtual mic or an external video source set before joining.